A data team shares a workspace for a spreadsheet-cleaning agent built on Claude Managed Agents (beta). One morning an expensive run turns up, and the developer who maintains the agent starts asking in chat who launched it.

The Claude Console already records the answer. On the Sessions page at `platform.claude.com/sessions`, the **Created by** column shows who started each session. The list covers every session in the workspace, together with its status, agent, token usage, cost and creation time, so the developer can spot the costly run and read its creator in the same row.

Selecting the session opens the session viewer, which shows what the agent did during the run. Only Developers and Admins can access that viewer.